**Chat and session tags: later changes and recorded usage**

Chat and session tags fix a value on usage, and that value holds in Usage and Cost Analytics API reports after someone changes the tag. It also holds when the chat or session is moved into a claude.ai project or out of one. There is one exception: after a move, some older usage doesn't follow this rule. Eligible Claude Enterprise organizations have these reports in beta.